Aisha's team runs a writing agent on the Claude Agent SDK with a packaged procedure for drafting release notes. In chat, she is happy for it to kick in when someone asks for notes. On release day, though, her script needs to trigger that exact procedure directly.

Agent Skills, which are `SKILL.md` files the SDK discovers on disk, support both patterns. A skill is model-invoked when Claude autonomously decides, from the context, that it is the right moment to use it, which covers the chat case. A skill is user-invoked when you dispatch it yourself by sending `/<name>` in a prompt. If her skill lives at `.claude/skills/release-notes/SKILL.md`, the release script sends `/release-notes` in its prompt to dispatch it directly.